# Questions and Answers: Explaining Why a Quarter Turned Out as It Did

These questions concern the earnings-analysis skill of the earnings-reviewer plugin in Anthropic's financial-services repository, and how its workflow has Claude find and state the causes behind reported results.

**What does Claude take from the earnings call?**
Step 4 has Claude read the transcript or listen to the call. It notes whether management sounds confident, cautious or defensive, and which topics get emphasis, such as product launches, geographic trends or competition. It also notes whether guidance was raised, lowered, maintained or introduced, and flags surprises or unexpected commentary.

**Why record the analysts' questions?**
The workflow treats them as an indication of what investors are concerned about.

**How is a change in profitability explained?**
Step 7, margin analysis, asks of both gross margin and operating margin whether it went up or down and why. The key drivers that it lists are pricing, mix, costs and leverage. The step finishes with the outlook going forward.

**What does a finished explanation look like?**
The workflow shows one with sample figures for a revenue beat. It opens with a bold headline that gives the size and the driver: "Revenue Beat by 3% Driven by Strong DTC Performance", where DTC means direct-to-consumer. The paragraph beneath quantifies the gap in dollars and percent. Revenue of $13.5B tops the analyst's $13.1B estimate by $400M (3%) and the $13.2B consensus by $300M (2%).

**Does the sample go beyond the variance?**
It does. It compares driver growth with estimates, reporting DTC up 18% year over year against a 12% estimate and wholesale at -5% against a flat estimate. It then cites management's explanation, which is strong digital demand and successful product launches.